# Maryland Community Compass: An Overview

Maryland Community Compass is the State of Maryland's neighborhood development data platform. It is free to use, and it gathers data insights, funding resources, and support in one place with the aim of fostering thriving businesses and communities across the state. The platform has a listing in the Claude marketplace, from which it can be added to Claude.

The Maryland State Innovation Team built the platform in partnership with Anthropic. Its marketplace listing reports that, since December 2025, it has served tens of thousands of users and has helped guide millions of dollars in state funding.

What the platform can do falls into four areas:

1. **Find Funding** deals with the public and private programs that can help pay for a project.
2. **Site Feasibility** evaluates individual parcels of land against federal, state, and local datasets.
3. **Community Plans** is a searchable collection of published planning documents.
4. **Neighborhood Insights** supplies metrics at the level of the census tract, along with state and county medians for comparison.

The four areas look at development from different angles. Find Funding concerns money, Site Feasibility concerns a specific piece of property, Community Plans concerns what published plans say, and Neighborhood Insights concerns conditions in the surrounding area. All four belong to the one platform that the Maryland State Innovation Team and Anthropic partnered on, and its scope is the state of Maryland as a whole rather than a single city or county.